No API keys have to be copied when a user lets Claude reach traffic data held in Savri, a web analytics platform in the Claude marketplace. Authentication is handled by OAuth 2.0 with PKCE instead. That is the method used by the Savri Claude Connector, the integration through which Claude reads Savri data and manages goals and funnels from chat.